**I thought unsupported dimensions in Claude's Usage and Cost Analytics API just came back null. Why do `organization_id` and `rbac_group_id` give me errors?**

Those two are exceptions to the usual behavior of this beta API, where a dimension that doesn't apply to your organization is `null` on every row.

`rbac_group_id` returns an error whenever teams aren't available to your organization.

`organization_id` works only for a parent organization's key. Any other caller gets an error, both from the dimension and from its filter, written `organization_ids[]` in a curl query string. To report across a parent organization's child organizations, authenticate with a key that has the `read:analytics` scope and was created at the parent organization level.